`/imessage:configure` is a skill in the iMessage plugin for Claude Code, installed as `imessage@claude-plugins-official` from Anthropic's claude-plugins-official GitHub repository. It checks whether the iMessage channel is set up and reviews the access policy, the rules that decide which senders reach the assistant. Its description names the occasions for it: a user asks to configure iMessage, asks "how do I set this up" or "who can reach me," or wants to know why texts aren't reaching the assistant.